`sessions.create()` is not where a multiagent roster goes in Claude Managed Agents (beta, header `managed-agents-2026-04-01`). The call starts a session that references a coordinator agent, and the roster, meaning the agents that coordinator can delegate to, is already part of that agent's configuration. It lives in `multiagent`, a top-level agent field. The agent's `tools[]` array is the wrong place for it too.